Seven platforms offer file viewing and editing by Claude with a stable status. Two are forms of Claude Models on Google Cloud, one Anthropic managed and one Google managed. Two are Amazon Bedrock and Amazon Bedrock (bedrock-runtime). The remaining three are Claude Platform on AWS, Microsoft Foundry and the Claude API. The feature carrying that status on all seven is the text editor tool, whose schema Anthropic defines.